To get a participant's video as YUV I420 frames in a Zoom Video SDK for Linux session, an application writes a delegate class and subscribes it to that participant's video pipe. Frames come in through one callback, and a second callback reports `RawData_On` or `RawData_Off`. The interface to subclass, per the Zoom plugin's guide in anthropics/knowledge-work-plugins, is `IZoomVideoSDKRawDataPipeDelegate`. Only these two callbacks are shown below; SDK 2.4.12 also requires `onShareCursorDataReceived`.

```cpp
class VideoEncoder : public IZoomVideoSDKRawDataPipeDelegate {
public:
    virtual void onRawDataFrameReceived(YUVRawDataI420* data) override { /* handle */ }
    virtual void onRawDataStatusChanged(RawDataStatus status) override {
        // RawData_On or RawData_Off
    }
};

user->GetVideoPipe()->subscribe(ZoomVideoSDKResolution_720P, new VideoEncoder());
```